**Which is more painful down the road in Claude Enterprise: adding another org, or breaking up the one we have?**

Breaking one up costs more. Adding a separate second organization later is cheaper than pulling apart one organization that you consolidated too much.

The difference comes from what an organization is: the boundary around members, groups, settings, and data, which nothing crosses. Pulling one apart requires a full rebuild, in which you stand up a second organization, sort out domain verification across both, and re-provision the members who move. Before placing everyone in a single organization, check whether any unit needs a separate Anthropic contract, uses an identity provider that can't join a shared sign-in, or must be walled off from another unit's data.